**Q: What's the very first thing I see when I start setting up privacy-legal?**

You get a short preamble and one choice. The cold-start-interview skill in the privacy-legal plugin (GitHub repository anthropics/claude-for-legal) tells Claude to open with a "fork-first" preamble of 3-4 short lines before asking anything else. It says that privacy-legal is for people who run the privacy program: PIAs (privacy impact assessments), DPA (data processing agreement) reviews, DSAR (data subject access request) responses and regulatory gap analysis. People outside that area are pointed to another command:

```
/legal-builder-hub:related-skills-surfacer
```

The preamble ends by asking whether you want the quick or the full setup, and the skill instructs Claude to wait for your pick before showing anything more.